Over 2 million bioactive compounds, 15+ million activity measurements, and data from 76,000+ scientific publications make up ChEMBL, the drug discovery database that the European Bioinformatics Institute (EMBL-EBI) maintains on an open-access basis. Researchers working on target identification or pharmaceutical research can reach this collection from Claude. The integration that does so is the ChEMBL connector, and the version of the database it connects to is the most recent one.